**Q: We don't have Limble or any live maintenance-system hookup. I figured that would cripple the morning plant pulse. Would it?**

According to the `morning-plant-pulse` skill in the Claude for Manufacturing plugin, it would not. The skill calls the lack of Limble, or of any other live CMMS (maintenance system) connector, negligible for this chain. Its reasoning is that the pulse is an overnight batch, so an export cadence is already the correct cadence. The maintenance rows arrive in the same scheduled drop as the production and planning exports. One requirement comes with this arrangement: the report's freshness banner must name maintenance as an export-sourced input, so that nobody assumes the maintenance data is live.